**Summarizing with a cheaper model during compaction**

Wanting a different, cheaper model to produce summaries is one reason to use SDK-based context compaction, alongside running an older model. The November 24, 2025 Claude Cookbook tutorial otherwise recommends server-side compaction for Opus 4.6. By default, the model that runs the agent in `client.beta.messages.tool_runner` (Anthropic Python SDK 0.74.1 or later) also condenses the history. Handing that job to another model takes the optional `model` key of `compaction_control`, shown here with a variable that holds the cheaper model's name:

```python
compaction_control={"enabled": True, "model": CHEAPER_MODEL}
```